On a marathon-training site, a weather function accepts exactly two temperature units. The developer has been listing them in the prompt and patching missing values with an `if` statement. He would prefer to state the rules on the parameter itself.

`betaZodTool()`, the Zod-based helper for the beta tool runner in the Anthropic TypeScript SDK, lets him do so by chaining Zod calls. The tool runner executes the tool whenever Claude calls it. Zod 3.25.0 or higher is required.

```typescript
inputSchema: z.object({
  location: z.string().describe("The city and state, e.g. San Francisco, CA"),
  unit: z.enum(["celsius", "fahrenheit"]).default("fahrenheit").describe("Temperature unit")
})
```

In the `unit` line, `z.enum` lists the permitted values, `.default` sets the fallback to `"fahrenheit"`, and `.describe` attaches the parameter's description. The whole `z.object({...})` is passed as `inputSchema`, next to `name`, `description`, and `run`.